Marta maintains a monorepo and finds herself typing the same note into Claude Code several times a day: which feature flags are currently switched on. She would like a script to tell Claude instead, without cluttering the chat.

A hook, a handler that Claude Code runs automatically at a lifecycle event, can do this through the `additionalContext` field of its JSON output. The string in that field goes into Claude's context window. Claude Code wraps it in a system reminder and places it in the conversation at the spot where the hook fired. Claude reads it on the next model request. Marta won't see it as a chat message in the interface, so she shouldn't take its absence from the chat as a sign that the hook failed. The string is capped at 10,000 characters.